**Q: I'm drafting a welcome note for a customer who runs their own bucket. Is it safe to promise that files show up instantly?**

Leave that promise out and say the opposite. With Enterprise Frontier Safeguards (EFS) on Claude Platform, new objects can take a while to appear in a customer-held bucket, and that's true on both Amazon S3 and Google Cloud Storage. The platform company, meaning you, should tell the customer to expect the delay.

The warning is useful during verification, when you send test requests with the customer's user profile ID through their linked workspace and the customer checks the bucket for new objects. On Google Cloud Storage, they look in the customer's own folders.